Premature latency optimization means applying speed techniques to a Claude API application before its prompt works well. The risk is that it might prevent a developer from discovering what top performance looks like. The better order is to engineer a prompt that performs well with no constraints on the model or the prompt, and to try latency reduction strategies afterward.